Four headers accompany a tool configuration sent to Claude Managed Agents with cURL: the JSON content type, the API key taken from `$ANTHROPIC_API_KEY`, the API version `2026-10-21` and the beta value `managed-agents-2026-04-01`. The call has the shape `curl -X POST https://api.anthropic.com/v1/agents "${HEADERS[@]}" -d '{...}'`, where the quoted body contains the agent definition and its `tools` array. To avoid retyping the headers, they are stored once in a bash array named `HEADERS`.

```bash
export ANTHROPIC_API_KEY="your-api-key"

HEADERS=(
  -H "Content-Type: application/json"
  -H "x-api-key: $ANTHROPIC_API_KEY"
  -H "anthropic-version: 2026-10-21"
  -H "anthropic-beta: managed-agents-2026-04-01"
)
```